During a planning call for a multi-site trial, a project manager asks who sets the rules for team members declaring outside interests, and whether everyone on the team is covered.

The customizable example text under 10.1.12 Conflict of Interest Policy gives a model answer. It appears in the protocol template of the clinical-trial-protocol skill, in Anthropic's GitHub repository anthropics/healthcare. There, study leadership acts in conjunction with a National Institutes of Health (NIH) Institute or Center, named by filling in the placeholder `<specify NIH Institute or Center (IC)>`. Together they have established policies and procedures for all study group members to disclose all conflicts of interest. They also "will establish a mechanism for the management of all reported dualities of interest."

The disclosure policies are described as already in place, while the management mechanism is promised. The manager should adjust the wording as needed to match the study.